Resubscribing to MCP events with a stale cursor (a saved stream position) need not bring an unbounded backlog. A client can set a floor in time, and replay then begins at the later of that floor and the cursor, so a value of `300000` milliseconds limits a week-old cursor to five minutes of history at most. The floor has no effect for event types that do not support replay or when `cursor` is `null`. All three delivery modes of SEP-3415, the Events extension (created 2026-10-05, status Final), accept it as the optional integer `maxAgeMs`.